An Anthropic API key written directly into Python notebook code can end up in version control along with that code. Claude Academy's "Building with the Claude API" course avoids the accident by moving the key into a separate file next to the Jupyter notebook, in the same directory. That file is named `.env`, it must always be listed in `.gitignore`, and it assigns the key to the variable `ANTHROPIC_API_KEY` on a line like this one, with the placeholder replaced by a real key:

```bash
ANTHROPIC_API_KEY="your-api-key-here"
```